The sandbox file is where Claude Managed Agents (beta) puts oversized results from Model Context Protocol (MCP) tools. Any MCP tool output exceeding 100,000 characters, about 25,000 tokens, is written to a file in the sandbox automatically. The model receives a truncated preview along with the file path, and it can read the full content from that location.